**A successful request is only the start**

The script behind a wedding seating planner marks an Access Transparency event "verified" as soon as the proof request succeeds, without ever opening the body. At that point nothing has been checked.

With the transparency log (beta, Compliance API), the client does the verification. The response from `GET /v1/compliance/transparency_log/inclusion` includes `hashes`, the audit path: base64 sibling hashes in the log's Merkle tree, running from the leaf (the event's entry) up to the root. Check that path, in the order given, against the event bytes you fetched from the Activity Feed.

The target of the check is the `checkpoint` field of that same response. It is the latest signed checkpoint, the one this proof verifies against, and it contains the tree size and root hash. The script should record success only after this check passes.